Judgment on a patent or civil element chart is left to the attorney, and the chart says so in its conclusion line: *"This skill does not conclude."* Instead of a verdict, it sorts elements into mapped or supported, needing evidence or in a gap state, and construction-dependent for patents or disputed for civil claims. A citation-verification note adds that each case, pin cite, column/line and deposition page:line has to be checked against the document it cites. Both requirements come from the `/claim-chart` skill in Anthropic's claude-for-legal repository.